**Who does what: dividing user profile work between Claude Code, you and Anthropic**

User profiles attribute Claude requests to end customers. On a cloud platform, the setup raises three questions whose answers differ by platform: which organization holds the profiles, what must be linked to it first, and where the ID rides in each request. The work splits among three parties.

**Claude Code handles ID placement.** Running the `/claude-api user-profiles` subcommand has Claude Code add user profiles to your code. What it writes puts each ID in the location your cloud platform expects. It creates no links between accounts, projects or organizations.

**You handle the organization choice and the links.** Select the Anthropic organization with care, since an account or project that you link can't be unlinked by you afterward. On Amazon Bedrock, the starting point for each AWS account's link depends on the account:

- An account for which you want Enterprise Frontier Safeguards or zero data retention (ZDR) always has its link started from AWS.
- Any other account is linked from the Verification Portal.

**The Anthropic account team is involved at three points.**

- If you offer ZDR to end customers, plan with the team how traffic will be separated, and do this before the first link.
- For a link that starts from AWS, ask the team how to do it.
- After linking through the Verification Portal, tell the team which accounts you linked.

Code generated by the subcommand is therefore only part of a rollout, and the linking tasks need their own owner.